A research lab manager checks her bot's status in Claude Code and is asked, "Is that everyone who should reach you through this bot?" She wants to know where each answer leads.

The question comes from the `/telegram:configure` skill in the Telegram plugin of Anthropic's claude-plugins-official repository. The skill tells Claude to show the allowlist, meaning the approved senders, and then ask.

If she says yes and the policy is still `pairing`, Claude is told to offer proactively to run `/telegram:access policy allowlist`, so that nobody else can trigger pairing codes. If people are missing, they DM the bot first, she approves each with `/telegram:access pair <code>`, and she runs the skill again once everyone is in. If the allowlist is empty and she hasn't paired herself, she first DMs the bot to capture her own ID.